Ingrid leads a small team at a logistics firm and must sign off a developer's C# chatbot prototype. She wants a checklist of what should happen when it runs, so she can tell whether it works.

The prototype follows the C# Model Context Protocol (MCP) client tutorial for .NET 10.0 or higher. An MCP client connects to an MCP server and lets Claude use that server's tools. After a command such as `dotnet run -- path/to/server.py`, the client does four things in order:

1. It connects to the specified server.
2. It lists the available tools, printing a line that begins "Connected to server with tools:" for each.
3. It starts an interactive chat session, announced by "MCP Client Started!", where she enters queries and gets responses from Claude (`claude-haiku-5-5` in this sample).
4. It exits the session when she is done, which she signals by typing `exit`.